A junior in-house lawyer sat through a board vote that split, with one director abstaining. He is unsure how to write up the item and the tally.

The agenda-item template in the board-minutes skill, part of the corporate-legal plugin in Anthropic's claude-for-legal repository, gives each item its own section. The section names who presented, reported on or led a discussion of the topic, and then gives a discussion summary. If a resolution follows, the template continues:

```
Upon motion duly made and seconded, the following resolution was adopted [by unanimous vote / by a vote of N for, N against, N abstaining]:
```

His split vote takes the second option, with the counts for, against and abstaining filled in. The resolution text comes next, written in the company's house language from the plugin's CLAUDE.md configuration file.